**I assumed I'd have to quit and relaunch Claude Code to change how often it asks for approval. Is that right?**

That's not necessary. The setting you mean is the permission mode, which every Claude Code session has. It determines which actions Claude can take without checking with you first. To change it, press `Shift+Tab` at any time while the session is running. The shortcut cycles through the permission modes and applies to the session you're in, so you can switch in the middle of your work and keep the same conversation going.